Finding which Claude Enterprise members are close to their cap means comparing what each has spent so far in the period with the limit that actually applies to them. A single listing provides both numbers for every current member, and its `source` field also tells where each limit was resolved from, such as a per-user override or the organization default. That listing is the Spend Limits API endpoint `GET /v1/organizations/spend_limits/effective`.